An executive's note-taking bot keeps giving up because she usually arrives late to her own Zoom calls. Her operations engineer, Malik, wonders which knob to turn. The bot joins on her behalf and cannot enter until she, the owner, is present.

The Meeting SDK Bot (Linux) guide in the partner-built Zoom plugin (anthropics/knowledge-work-plugins) addresses this case. It advises increasing `join_retry_attempts`, the maximum number of join tries (default 5), for high-priority meetings or when the owner is often late. The same parameter should be decreased for testing or short-lived meetings.

The companion setting, `join_retry_interval_ms`, is the wait between tries (default 60000, one minute). The guide says to increase it for meetings with a long pre-join buffer and to decrease it when faster failure detection is needed. Malik therefore raises the attempt count first, for example with `export BOT_JOIN_RETRY_ATTEMPTS=10`.